Shorter overall runtime and comprehensive coverage of a problem space are the two gains that Anthropic's "Building Effective AI Agents" guide credits to replacing sequential processing with agents that run side by side. In such a setup, every agent is able to generate its own results inside the workload, such as calling tools or writing updates to separate data stores. The guide calls this arrangement the concurrent orchestration pattern, its form of parallel workflow.